`~~category` is the placeholder form used in the files of the Operations plugin, part of Anthropic's knowledge-work-plugins repository on GitHub. Each placeholder stands for whatever tool the user connects in that category. As an example, `~~ITSM` refers to the user's service management tool, which might be ServiceNow, Zendesk, or any other such tool that has an MCP server.

```
~~ITSM
```